Accessibility checks are among the tasks that a Claude marketplace listing says can be run in plain English, and four tools on that listing carry the word accessibility. They are `getAccessibilityAuthConfig`, `createAccessibilityAuthConfig`, `fetchAccessibilityIssues` and `accessibilityExpert`, and they belong to the BrowserStack plugin, which covers testing across web and mobile.